A software engineer is weighing whether to apply to Kepler and worries that she would spend her career on a single finance product. What has the company's leadership said about its plans? In Anthropic's April 30, 2026 article on how Kepler builds with Claude, CEO Vinoo Ganesh addressed the point directly. "Kepler Finance is our first product," he said. "It won't be the last." Kepler Finance is the company's research platform for financial services, which pairs Claude's reasoning with deterministic infrastructure that verifies answers. The article also describes Kepler's platform as domain-agnostic by design, with finance chosen deliberately as a starting point. Ganesh's remark states an intention; he did not name a second product.